**Questions and answers about the BigID plugin for Claude**

*Where does the plugin's connector point?*
The BigID MCP connector that comes with the BigID plugin connects to bigid-mcp.bigid.cloud.

*How many skills does the plugin list, and what are they called?*
There are six on the Claude marketplace listing. Two have names that begin with "bigid-create": bigid-create-assessment-template and bigid-create-jira-tickets-for-policy-violations. The remaining four are bigid-access-graph, bigid-regulations-and-frameworks, bigid-security-posture and bigid-shadowai-and-ai-risk.

*Which findings does bigid-security-posture put first?*
When it triages BigID DSPM security cases, it ranks credential exposure above everything else. The listing names passwords, tokens, keys and secrets as the credentials in question. The skill is meant for users who ask about security posture or about DSPM cases.

*Is there a skill for cases that involve AI systems?*
Yes. The bigid-shadowai-and-ai-risk skill also triages BigID DSPM security cases, but its scope is AI risk and Shadow AI. That covers credentials or regulated data found inside AI/LLM platforms, vector stores, model packages and training datasets.

*Does bigid-create-assessment-template require a file?*
It does not. The skill can work from an uploaded Word, Excel or PDF document, and it interviews the user if none is provided. By either route, it builds and creates a brand-new BigID PIA custom template. The listing describes this template as the reusable form definition.